# Required, but only sometimes: conditional rules in the server's configuration

Some settings of a self-hosted Claude Managed Agents server are optional until another choice makes them necessary. Find the conditions that match your deployment.

**If you use `inference.provider: vertex`,** set `inference.region` (`CMA_INFERENCE__REGION`) to a location in Google Cloud's Agent Platform. It has no default. Set `inference.project_id` (`CMA_INFERENCE__PROJECT_ID`) too, unless the Google credential already names a project.

**If you use `bedrock`,** the Region is optional, because the server can rely on the AWS SDK's default chain.

**If you use `foundry`,** choose between two settings and don't set both. `inference.foundry.resource` (`CMA_INFERENCE__FOUNDRY__RESOURCE`) sends calls to `https://<resource>.services.ai.azure.com/anthropic`. `inference.foundry.base_url` (`CMA_INFERENCE__FOUNDRY__BASE_URL`) reaches the resource elsewhere, for example through a proxy, at a URL ending in `/anthropic`.

**If any of the following is true,** supply `store.credentials_encryption_key`, the key that encrypts credentials in the PostgreSQL database, whatever `store.allow_unencrypted_credentials` says:

- The install uses Docker Compose.
- `git.allowed_hostnames` is set.
- OAuth credentials are stored without a secret manager.
- The database has had a key at any time.

Whatever the key encrypted becomes unrecoverable if its only copy is lost or overwritten.

**If you deploy on Kubernetes,** the Secret holding the server's keys must contain an entry named `CMA_STORE__CREDENTIALS_ENCRYPTION_KEY`. An empty value satisfies this rule, but a missing entry doesn't.

**If you add fixed request headers,** quote each value. `inference.headers` is unset by default, can be written only in the settings file, and applies to every model call. A bare `true` or `0042` isn't text to YAML, and the server won't start with it:

```yaml
inference:
  headers:
    x-site-code: "0042"
```